**How to go from an agent file to a running Claude Managed Agents session**

`ant apply` is the command in the `ant` CLI that creates and updates Claude API resources from files in a repository. It needs CLI version 1.30.0 or later. Applying a file creates or updates the agent, and running that agent is a separate step in which you start a Claude Managed Agents session.

1. Describe the agent in a Markdown file under `agents/`, for example `agents/summarizer.md`. Configuration goes in the frontmatter, and the body becomes the system prompt.

```markdown
---
name: Summarizer
model: claude-opus-5-6
---

You are a helpful assistant that writes concise summaries.
```

2. Apply the file from the repository root.

```bash
ant apply agents/summarizer.md
```

3. Read the plan, which lists the changes the command intends to make, and answer `y` to approve it. The output then reports the ID of the new agent, such as `agent_011CYm1BLqPXpQRk5khsSXrs`.

4. Commit `claude-lock.json`. This lockfile maps each file to the resource it created, so later runs update the same agent.

5. Start a session to run the agent. You can do this from the `ant` CLI or from an SDK, and an agent that `ant apply` updated is run the same way as one it just created.

Once these steps work by hand, they can be automated, because the `ant` CLI supports scripting patterns and is also usable from Claude Code. A script that runs `ant apply` with no terminal attached has to pass `--yes`, since the command cannot ask for confirmation there.